Agents from Claude for Financial Services can be deployed headlessly through the Claude Managed Agents API, and in that mode they may need to output a presentation or a spreadsheet as a file. Anthropic's financial-analysis plugin covers this with two skills that carry no slash command. A `.pptx` file is produced by pptx-author, while a `.xlsx` file is produced by xlsx-author, each labeled in the anthropics/financial-services repository as a Managed Agent mode skill.